**I'm about to open a pull request and don't want PR Steward touching it at all. Is there a way to block it up front, before it adds any label?**

There is. Include this marker in the description when you open the GitHub pull request:

```html
<!-- claude-pr-steward-disable -->
```

The marker keeps PR Steward, the agent that pushes commits for review feedback and attempts to fix failing checks and merge conflicts, off that pull request from the start.

If you change your mind and want PR Steward on that pull request later, remove the marker from the description first. After that, start it by commenting `@claude steward` or adding the `claude-pr-steward-watching` label, both of which need write access to the repository.